**I've used `container.skills` in the Messages API before. Is it the same when I give Agent Skills to Claude Managed Agents?**

No, the usage differs by product. Listing Skills in `container.skills` alongside the code execution tool is the Messages API method. Managed Agents offers two routes of its own:

- Attach the skills in the agent's `skills` array.
- Load them from a GitHub repository that is mounted on the session.

The two routes attach at different places. The `skills` array belongs to the agent, while the GitHub repository is mounted on the session. If your skills live in a GitHub repository, mounting it on the session is a supported way to load them.